**Q: So if our page says "Saves 5 hours per week," the claude-for-legal marketing-claims-review skill will back that number up for us, right?**

No, substantiating claims is outside its scope. Substantiation here means the evidence behind a claim, and for "Saves 5 hours per week" the skill says to look for a study or customer data with a disclosed sample. What the skill does is identify which claims need substantiation and who has the data. Its output includes a table headed "Substantiation needed before ship," which lists each claim, the type of data needed, and whom to get it from, such as the PM, the data team or engineering. The evidence itself has to come from those people.